**Draft first, then repair in a second request**

A developer whose long prompt yields an article that misses some constraints doesn't have to keep fighting with one massive prompt. The alternative is to treat Claude's first response as a possibly imperfect draft. A second Claude API request then hands that same article back to Claude along with targeted instructions that address only the problems, such as removing emojis. Sending the initial prompt and following it with a focused revision request is the two-step chaining approach.